**Q: Already inside a Claude Code CLI session. Do I have to quit to pull in a cloud session?**

No restart is needed. Type either of these commands at the prompt of your existing Claude Code CLI session:

```
/teleport
/tp
```

Both open the same cloud session picker that `claude --teleport` shows from the command line. Teleporting means pulling a cloud session into your terminal so you can continue it locally: pick a session, and Claude verifies that you're in the correct repository and loads the conversation. The usual teleport requirements hold, including a clean git state and being authenticated to the same claude.ai account used in the cloud session.